**API key errors in Claude Code with a locked macOS keychain**

A macOS user whose keychain is locked can run into API key errors in Claude Code. On October 30, 2025, version 2.0.30 addressed that case with a hint that tells the user which command to run. The hint applies to macOS with a locked keychain, and the command it names is `security unlock-keychain`.